**Does an early reminder hurt task performance?**

It depended on the workload in Anthropic's tests. A browse workload whose executor already consulted the advisor model at a baseline rate of 86 percent used it more after a reminder at turn 2, with no cost to performance. Workloads that ordinarily waited until turn 7 or beyond for their first advisor call fared worse: there the same reminder was correlated with a decline of 3 to 4 percentage points. The reminder tested was the mid-conversation nudge for the advisor tool, a beta Messages API feature pairing a faster executor model with a higher-intelligence advisor.